**Keeping the shared Claude for Legal profile current**

When a firm's details change, such as its headcount or its Head of Legal, a Claude for Legal user has two ways to bring the shared Company Profile up to date. The user can open the profile file and change the text by hand. Alternatively, the user can pick any Claude for Legal plugin and run its interview again. The template in Anthropic's `claude-for-legal` repository names both routes: "Edit directly or re-run any plugin's `/cold-start-interview` to update."